`events/unsubscribe` applies to just one of the three delivery modes in the MCP Events extension (SEP-3415, Final, created 2026-10-05): webhook delivery. Poll subscriptions are implicit, so a client leaves one by ceasing to poll. Push subscriptions are scoped to the long-lived `events/stream` request, so closing or cancelling that request is what ends them.